**When stdout logging is safe in a Kotlin MCP server**

Whether a Kotlin Model Context Protocol (MCP) server can send log lines to standard output depends on how it talks to clients. If it communicates over STDIO (standard input and output), stdout is off limits, because log text there would corrupt the JSON-RPC messages. If its replies travel as HTTP responses, log lines on stdout leave them untouched. The server type for which standard output logging is acceptable is therefore the HTTP-based MCP server.